**Q: My Claude message box shows both "Chat" and "Cowork". Steps to start a Cowork session?**

That is the legacy setup, where Chat and Cowork are separate options, and a Claude Cowork session begins from the same message box you use for a chat:

1. Go to claude.ai/new or open Claude Desktop.
2. Select **Cowork** in the message box.
3. Enter the outcome you want in everyday language.
4. Send the message, and the session starts.

These steps are specific to accounts that display the two options separately. On an account where Chat and Cowork have been combined, there is nothing to select first, and you describe the task in any new conversation.